A QA lead's team always lists reproduction steps first in bug summaries and confirms each bug against the latest build notes. Claude's summaries skip both habits, and different teammates keep typing the same correction.

When Claude Tag misses a pattern a team follows, including how the team checks work, the correction can be saved to memory. The lead uses the phrase `remember for this channel`:

```
@Claude remember for this channel: bug summaries start with reproduction steps, and each bug is checked against the latest build notes.
```

The correction goes into the channel's notes, which apply to every thread in that channel. Everyone who works with Claude there benefits from it going forward.